On his laptop, Farid keeps the Anthropic key in a small settings file. The build machine at his accounting firm supplies it as an environment variable and has no such file. His Rust chatbot stops at startup there, so he has been creating an empty file to get past the error.

The Rust client from the Model Context Protocol (MCP) tutorial "Build an MCP client" treats the `.env` file as optional. Its `#[tokio::main]` entry point begins like this:

```rust
#[tokio::main]
async fn main() -> Result<()> {
    // .env is optional; the key may come from the environment instead.
    let _ = dotenvy::dotenv();
```

`dotenvy::dotenv()` loads `.env` when the file exists, and `let _ =` ignores the failure when it does not, because `ANTHROPIC_API_KEY` may already be in the environment. Farid can delete his empty file. The key must stay secure wherever it is stored.